The safety data bucket and the Case bucket of a workspace shouldn't be changed or removed while Safety Cases are open in Enterprise Frontier Safeguards (beta). A Safety Case asks your team to investigate messages, and the response file that answers it is written to the Case bucket. Altering either bucket too early means Anthropic might not read that file. Respond to each open case, wait until it closes, and then make the change.